Imagine an agent built on the Claude API whose code trims earlier messages before each new call. A developer investigating caching trouble finds that step while reading the loop. Edits or reordering of earlier messages would count in the same way, as would changes to `system` or `tools` between calls. A loop that left all of these alone would need no follow-up, but for this one the next step to offer is `/claude-api preserved-thinking-migration`.